Fifty thousand crossword answers need clues, and the puzzle app's developer has a loop that asks Claude for one clue, waits for the reply, then asks again. Nobody is watching the loop run, because the clues are for next season. The bill is the real worry.

This is a job for batch processing, which Claude Platform offers through the Message Batches API. The developer stops sending Messages requests one at a time for immediate responses and submits many of them together as a Message Batch. They run asynchronously, and the results are retrieved after processing ends.

Batching cuts costs by 50 percent and increases throughput. It fits when three things are true, as they are here: the volume is large, cost matters, and no one needs an answer right away. Hints that a player requests mid-puzzle do need an immediate response, so those stay as ordinary Messages API calls.